**Is `/v1/organizations/tunnels` still the right endpoint?**

*Our automation for MCP tunnels on Claude Platform calls that path and works fine. A colleague says it's outdated.*

Your colleague is right. That earlier Admin API surface is deprecated, though it continues to function during a migration window. The current Tunnels API for this research preview feature differs in three places:

| Item | Old | New |
| --- | --- | --- |
| Path | `/v1/organizations/tunnels` | `/v1/tunnels` |
| Beta header | `mcp-tunnels-2026-05-19` | `mcp-tunnels-2026-06-22` |
| Token scope | `org:manage_tunnels` | `workspace:manage_tunnels` |

To migrate, change all three: the request path, the `anthropic-beta` value, and the scope of your Workload Identity Federation (WIF) token.